**`/employment-legal:matter-workspace list`**

`/employment-legal:matter-workspace list` is a subcommand of the matter-workspace skill in the employment-legal plugin, part of Anthropic's claude-for-legal GitHub repository. A matter is one client engagement kept in its own folder, named by a slug. The subcommand tells Claude to enumerate `matters/*/matter.md`, read each file's front-matter or first few lines for its status, and print a table with these columns:

```
Slug | Client | Matter type | Status | Opened | Active
```

An asterisk (`*`) marks the active matter. Closed matters found under `_archived/*` are printed below a separate "Archived" heading, if any exist.